Firewall rules on a recipe app's container block a list of low-quality food blogs, yet the meal-planning agent keeps citing them. The developer is puzzled, since the agent's tools were supposed to run in that container.

In Claude Managed Agents, an environment with `config.type: "self_hosted"` brings bash, file operations and code into the developer's container, but two tools are exceptions. `web_search` and `web_fetch` execute on Anthropic's servers for both `cloud` and `self_hosted` environments, so their requests do not pass through the container's firewall.

The controls are in the agent toolset, the agent's set of built-in tools. There the developer can list the unwanted blogs in `blocked_domains`, name the acceptable sites in `allowed_domains`, or turn both tools off if the agent should not use the web tools at all.